The local rules step of the `build-guide` skill (legal-clinic plugin, anthropics/claude-for-legal) asks the supervising attorney: "What court(s) does your clinic practice in? Any local rules or forms students need to use?" Claude is told to check `## Jurisdiction` in the plugin's `CLAUDE.md`, where the state and primary court are already set at cold-start, the plugin's setup interview. The step therefore concentrates on local rules and forms specific to the practice area, and offers to capture a short list of pointers that student-facing skills should use when drafting or advising.